**Q: How fresh is the data on a Claude-built Android widget? Mine seems frozen since I turned on Battery Saver.**

Battery Saver explains it. While it's on, a custom Claude for Android widget updates only when you tap one of the widget's buttons or open Claude.

Otherwise, a widget usually loads new data every 15 to 60 minutes, and it does so even while the screen is off. It loads less often when the phone isn't being used, so a phone that has been left alone for a while may show older data. Custom home screen widgets are in beta on the Pro, Max, and Ultra plans.